JetBrains, Qodo and Tabnine appear under Coding tools in "Powered by Claude", Anthropic's curated list of businesses that use Claude. JetBrains develops developer tools and IDEs (integrated development environments), including IntelliJ IDEA and PyCharm. Qodo provides a unified platform to deploy and govern custom agents across the entire software development lifecycle (SDLC), from initial coding to agentic code review. Tabnine builds AI infrastructure that embeds context-aware AI into that lifecycle with control, security and governance.